# Decision Guide: Which Inspection Method Fits Your Claude Agent?

Agents built with the Claude API need environment inspection, a way for Claude to observe what its actions did. The right method depends on what the agent touches.

**Does the agent modify files?**
Have Claude read the file's contents before making modifications. For instance, when asked to add an "/items" route to a Python file, Claude reads the existing `main.py` to understand its structure and then adds a `get_items` function. That order keeps the change from breaking what already works.

**Does the agent operate a user interface?**
Use screenshots after UI interactions. Computer use, where Claude acts on an interface through a computer tool, works this way: each time Claude types text or clicks a button, a screenshot comes back immediately so that Claude can understand what happened. In one example, Claude types "Did you read @" and the returned screenshot shows "Did you re" in the page's text box. Feedback of this kind is essential.

**Does the agent call APIs?**
Let Claude check each API response for the expected data.

**Does the agent generate content?**
Validate the result against the requirements. For a video creation agent, the system prompt (the standing instructions sent to Claude) can tell Claude to pull screenshots out of the video with FFmpeg at regular intervals for a visual inspection, and to compare the generated content with the original requirements.

| Agent works with | Inspection method |
|---|---|
| Files | Read contents before modifying |
| User interfaces | Take screenshots after interactions |
| APIs | Check responses for expected data |
| Generated content | Validate against requirements |